The author of a route-planning plugin at a mapping company uploaded a build that colleagues never received, because the automatic check of its contents held it back. He asks the admin tooling developer whether anyone can still open that build to see what went into it.

An admin can. The Plugins API, offered only to Claude Enterprise organizations, returns a version's archive whatever its content-scan result, so versions withheld from members can be inspected. The call is:

```
GET /v1/organizations/plugins/{plugin_id}/versions/{version}/content
```

It needs an Enterprise Admin API key with the `read:plugins` scope, and the response is the stored `.zip` file with `Content-Type: application/zip`. Here `{version}` has to be a version ID, such as `pluginver_01Km7tL4pR9xF5sU2zV3jP6q`. The word `latest` is not accepted on this endpoint, even when the withheld build is the newest one.